Marta, a workforce manager at an insurance call center, is planning a reorganization. She has asked a developer for a tool that opens new groups, moves some under different parents, shifts staff around and retires old groups. The developer needs the list of permissions.

The `granular-scopes.md` file in the Zoom plugin for Claude (Anthropic's knowledge-work-plugins repository) lists the OAuth scope, or permission string, for each Zoom Contact Center Teams endpoint. Changes split three ways:

- `contact_center:write:team:admin` creates a team and assigns team agents or supervisors.
- `contact_center:update:team:admin` updates a team or moves it.
- `contact_center:delete:team:admin` deletes a team and unassigns team agents or supervisors.

Removing a person from a team therefore falls under the delete scope even though the team survives. Marta's tool assigns, moves and unassigns, so the developer requests all three.